Adding a role to the Inference hooks exclusion list or taking one off, changing **Inspect**, or altering which roles are inspected all affect whose requests a Claude Enterprise organization's AI security server sees. Each of these actions can be audited afterward in the organization's Activity Feed. For exclusion list edits, look for role permission changes, which carry the names `rbac_role_permission_added` and `rbac_role_permission_removed`.